**Worked example: planning an SDK migration against MCP's deprecation window**

Suppose you maintain an SDK for the Model Context Protocol (MCP). A deprecation SEP (a community-reviewed proposal) retires a feature and names a replacement, and both changes land in the same upcoming specification revision. The timeline below applies SEP-2596, the feature lifecycle policy created 2026-04-17, as it was accepted.

**Step 1: find the starting point.** The date on the deprecation SEP does not start the clock. SEP-2596 measures the twelve-month window from the release of the revision, which is a date you already follow. Call that release month 0.

**Step 2: check the replacement.** It is new in the same revision, and that is acceptable. A deprecation only takes effect once its revision is released, so the replacement gets proven during the twelve months themselves. It did not have to ship in an earlier, separate revision.

**Step 3: divide the window.** Twelve months covers at least two of the six-month release cycles discussed at the NYC maintainer meeting of March 31, 2026. The first is meant for SDK maintainers like you to ship migration support. The second is for downstream adoption.

**Step 4: read month 12 correctly.** It is the earliest point at which the feature can be removed, and it is not a deadline for removal. Removal under SEP-2596 is permissive rather than automatic. Core Maintainers may keep the feature Deprecated for longer, for as long as the ecosystem needs it.

One exception can move the date forward. If the feature presents an active security risk with no in-place mitigation, Core Maintainers may approve a shorter window, though never less than ninety days between deprecation and earliest removal.